A lawyer reading a civil element chart for a Delaware, New York or California matter is told up front when that state's elements depart materially from the baseline. One opening line states the divergence, says the chart follows the state's formulation, and offers to reload if that choice is wrong. The line is labeled "Jurisdiction note", and it is prescribed by the `claim-chart` skill in the litigation-legal plugin of Anthropic's claude-for-legal GitHub repository.